A hiking-trail app will send short condition reports to a cheap, quick model and route-planning questions to stronger ones. One set of written instructions serves all of them, and the developer wonders whether a single trial run is enough.

It is not. The instructions are an Agent Skill on Claude Platform, and a Skill acts as an addition to a model, so its effectiveness depends on the model underneath. She should test the Skill with every model that she plans to use, asking a different question of each:

* **Claude Haiku** is fast and economical. Does the Skill give it enough guidance?
* **Claude Sonnet** is balanced. Is the Skill clear and efficient?
* **Claude Opus** has powerful reasoning. Does the Skill avoid over-explaining?

If the app later drops one of these models, only the models that remain in the plan need testing.